On Monday a developer advocate named Felix prepared several sample conversations for a workshop, stopped the server, and went home. On Tuesday he started it again and found the sidebar empty.

Nothing broke. The Simple Chat App demo in anthropics/claude-agent-sdk-demos stores chats in memory, so its data is lost whenever the server restarts. That storage is implemented in `server/chat-store.ts`.

For the workshop, Felix has to create his conversations after the server starts and keep it running. For production use, the demo's README suggests considering two changes. One is replacing the in-memory `ChatStore` with a database. The other is transcript syncing: for agent sessions to persist across restarts, the Claude Agent SDK's conversation transcripts must be persisted and restored, since the SDK maintains internal state for multi-turn conversations that has to be synced with storage.